Every automated check is green for a refactoring agent built on the Claude API: tests pass and the diff applies cleanly. Reviewers still grumble that some changes sprawl across unrelated files and that the pull request descriptions are vague. The team considers handing all grading to a model that reads the agent's conversation.

That would go too far. A judge reading a coding transcript is grading the narration, not the result. The programmatic end-state checks should stay, and an LLM judge, a model used as scorer, is layered on only for taste dimensions that a check cannot see: readability, minimality of the diff and quality of the PR description. The judge can score against a rubric or compare two outputs pairwise. Whether the code works remains a question for the tests run in the disposable workspace.